# Worked example: reading the response after archiving a federation rule

Suppose you archive the Claude API federation rule named `prod-deploy-pipeline` with the Archive Federation Rule endpoint and receive status 200. The body is a `FederationRule`, the authorization rule that ties an external OIDC identity to Anthropic by checking match conditions and minting an OAuth access token for the resolved target. This excerpt of the example body uses placeholder values:

```json
{
  "id": "fdrl_01SDCCSbTxrXDpWc1phhtcfK",
  "type": "federation_rule",
  "name": "prod-deploy-pipeline",
  "archived_at": "2019-12-27T18:11:19.117Z",
  "archived_by_actor_id": "archived_by_actor_id",
  "match": {
    "audience": "audience",
    "claims": {
      "foo": "string"
    },
    "condition": "condition",
    "subject_prefix": "subject_prefix"
  },
  "target": {
    "service_account_id": "svac_01SDCCSbTxrXDpWc1phhtcfK",
    "type": "service_account",
    "service_account_name": "service_account_name"
  }
}
```

Start with `type` and `id`, which confirm that the object is a `federation_rule` and tell you which one. The full body also includes `description`, `issuer_id`, `issuer_name`, `oauth_scope`, `token_lifetime_seconds`, `applies_to_all_workspaces` and `attributes`.

Next, `match` shows four keys: `audience`, `claims`, `condition` and `subject_prefix`. The `target` here is of type `service_account`, given by both an ID and a name.

Now send the same request a second time. Archiving is idempotent, so the rule comes back again, and `archived_at` still shows its original value instead of the time of the repeat call.

Finally, consider what the archived rule no longer records. Archiving empties `workspace_id` and `workspace_ids`, so if you want to know which workspaces those fields listed, note them before you archive.